Players arguing over a board game use a rules assistant to settle disputes, and they want to see the passage behind each ruling. The developer appended "quote the rulebook" to the prompt and now parses quotation marks out of the answer by hand.

Citations on the Claude API fit this need: text blocks in the response carry entries pointing to the cited passage. In the C# SDK, the setting belongs to the individual document. Setting `Citations = new CitationsConfigParam { Enabled = true }` on the document block turns it on:

```csharp
new DocumentBlockParam
{
    Source = new PlainTextSource(rulebookText),
    Title = "Rulebook",
    Citations = new CitationsConfigParam { Enabled = true },
},
```

`rulebookText` is a string holding the rules. Because citations are enabled per document, an expansion's rules sent as another block get the setting on their own block. Results appear in `TextBlock.Citations`, which is null when a block cites nothing.